**Local servers that stopped after an October update**

Devon, a data engineer, used a plugin from his company's marketplace that ran a small MCP server on his laptop. After Claude Desktop updated, that server no longer started, and neither did one defined in his own Claude Code settings.

His administrator had set the managed configuration key `isLocalDevMcpEnabled` to `false`. In Claude Desktop v3.1623.0 (2026-10-20), that value began to also stop local MCP servers from three places: plugins (the organization's marketplaces included, but not the org-plugins directory), Claude Code's `managed-mcp.json` if the servers use `${VAR}`, and, in Code, Claude Code's own configuration files.

Later releases narrowed the rule. From v3.1623.4 (2026-10-22), a `managed-mcp.json` server with `${VAR}` only in `env` values ran. From v20.24353.0 (2027-01-05), servers of plugins required or installed for all users started in Code sessions, unless `allowedPluginMcpServers` was set.